Darius coaches founders on investor pitches. Some startups need a story-led pitch set against a numbers-led one, while others need a technical version weighed against a plain one. He wants to know which LLM design would draft the rival versions for him.

The orchestrator-workers pattern in the Claude Cookbook (recipe published December 19, 2024) suits this. An orchestrator LLM picks the subtasks and worker LLMs carry them out. It is meant for complex tasks whose subtasks cannot be predicted in advance, and three signs point to it:

- The task requires multiple distinct approaches or perspectives.
- The optimal subtasks depend on the specific input.
- Different strategies or styles need to be compared.

All three describe Darius's work: he needs several pitches, the right ones vary by startup, and the aim is to compare them.